Several control deficiencies can each fall short of significance and still be significant when added together. To check for this in SOX 404 work, a tester gathers every deficiency that shares a process or affects the same assertion, asks whether the combined effect could lead to a material misstatement, considers whether deficiencies in compensating controls make the others worse, and records both the analysis and the conclusion. Anthropic's audit-support skill, part of the finance plugin in the knowledge-work-plugins repository, calls this procedure deficiency aggregation.